# Which Java members become schema properties in Claude structured outputs

Structured outputs is the Claude API feature in which Claude's reply follows a JSON schema. With the Claude Java SDK, you pass a class to `outputConfig(Class<T>)` and the SDK derives that schema for you. Member visibility sets the starting point: `public` fields and `public` getter methods become properties, and non-`public` fields and getters are left out.

Two Jackson annotations override that default in opposite directions. `@JsonIgnore` removes a `public` field or getter from the schema. `@JsonProperty` brings in a field or getter that isn't `public`.

```java
static class Entry {
    public String title;          // included by default

    @JsonIgnore
    public String genre;          // excluded

    @JsonProperty
    private String isbn;          // included

    private String scratch;       // excluded by default

    private String myValue;
    public String getMyValue() { return myValue; }
}
```

The last pair shows how naming works for encapsulated data. When a `private` field has a `public` getter, the SDK takes the property name from the getter, so `getMyValue()` contributes a property called `"myValue"`. A getter whose name doesn't follow the convention needs `@JsonProperty` on the method.

After these rules apply, every class must still have one property or more. A validation error occurs when the class has no fields or getters, when every `public` member carries `@JsonIgnore`, or when there is nothing `public` to draw on and none of the non-`public` members has `@JsonProperty`.